**I build apps with an Anthropic API key. Where do I register an inference hook for that traffic?**

There's nowhere to register one for it. Inference hooks, which route requests to an organization's AI security server for an allow or deny verdict, belong to Claude Enterprise. Claude Platform organizations, meaning API access through the Platform, are out of scope. Moving the workload to Amazon Bedrock or Google Cloud doesn't help, since the feature isn't available on either.

If your company also has a Claude Enterprise organization, hooks can govern conversations in its Claude products. Configuring them takes the `organization:manage` permission in claude.ai, and only the Owner and Primary owner roles hold it.